**`inferenceVertexWorkforceOidc.omitOfflineAccess` in Claude Desktop**

`inferenceVertexWorkforceOidc.omitOfflineAccess` is a boolean subfield that leaves `offline_access` out of the OIDC (OpenID Connect) scope request. Claude Desktop added it in v1.17377.1 on 2026-06-30. That dotted name is the MDM form, used for plist or registry deployment. In JSON for a local file or bootstrap remote configuration, the field is nested under `inference`, `credential` and `oidc`:

```json
{
  "inference": {
    "credential": {
      "oidc": {
        "omitOfflineAccess": true
      }
    }
  }
}
```